Adding and listing resources on a Claude Managed Agents session (beta) both take the session ID positionally in the Anthropic Go SDK, while removing one arranges its arguments differently. There, the positional slot belongs to the ID of the resource being detached, and the session is named through a `SessionID` field in the params. This is the shape of `client.Beta.Sessions.Resources.Delete`.

```go
params := anthropic.BetaSessionResourceDeleteParams{SessionID: session.ID}
_, err = client.Beta.Sessions.Resources.Delete(ctx, resource.ID, params)
if err != nil {
    panic(err)
}
```